An owner with no Shopify connection can still produce product posts by uploading a picture from their photo folder and typing the price, with other details taken from the brief. Nothing may publish until that price has been confirmed out loud. Anthropic's small-business plugin treats this route as "a complete path" in the Shopify reference of its social-content-engine skill.